A redlined contract is the document that Claude can produce from a contract review. It is the agreement with tracked changes in the text and comments in the margins that explain each edit. The markup covers two questions at once: what to change and why the change matters. The result resembles having a legal team mark up the document, with reasoning attached to the proposed wording.